**Why the chat window shows only an introduction**

Diego wired up footnoted answers for a recipe site, but his page displays just an opening line and nothing else. His code reads only the first item of the reply.

With citations enabled, a Claude API response returns `content` as a list of several `text` blocks. Blocks making a claim from a document carry a `citations` array. Introductions, separators such as `"\n\n"` and uncited remarks are text blocks without citations. In the Claude Cookbook's loyalty program example, which uses `claude-sonnet-5-5`, the first block was merely an introduction.

Diego should walk the whole list and check each block. In Python, where `response` is the result of `client.messages.create`:

```python
for content in response.content:
    print(content.text, end="")
    if hasattr(content, "citations") and content.citations:
        for citation in content.citations:
            print(f" [{citation.cited_text}]", end="")
```

The check lets uncited blocks print as ordinary text.